An account manager at a software firm types "Write an email about the project delay" into Claude and gets back a bland note that could go to any customer. A generic response like this usually means that the prompt didn't give Claude enough context about the specific situation. The fix is to add details about the audience, the writer's role or the constraints.

She rewrites the request: "Write an email to our enterprise client explaining that the software integration will be delayed by two weeks. They've been patient so far but this is the second delay. Keep it professional but apologetic."

The new prompt tells Claude who will read the email, what is delayed and for how long, what has already happened with this client, and which tone to use. The first prompt held none of those details.